**Adaptive thinking with Claude Managed Agents on Foundry or Google-managed Google Cloud: listed or not?**

It isn't listed. For adaptive thinking, the mode in which Claude chooses whether and how much to think on each request, three platform options have a Messages API entry and nothing for Managed Agents: Claude Models on Google Cloud (Google managed), Microsoft Foundry (hosted on Anthropic) and Microsoft Foundry (hosted on Azure). Plan on the Messages API when you use adaptive thinking on any of them.

Managed Agents does have an adaptive thinking entry on the Claude API, Claude Platform on AWS and Claude Models on Google Cloud (Anthropic managed). Note the difference between the two Google Cloud options: the Anthropic-managed one lists both APIs, while the Google-managed one lists only Messages.